One instruction can produce both a new function and its tests. A user asks a Claude 4 or later model to put a function computing pi to the 5th digit into `main.py` and to make a `test.py` that checks it. Claude first looks at what `main.py` holds, then adds the function, then creates `test.py` and fills it with tests, all automatically. The file operations run through developer-written handlers for the commands of the Text Editor Tool, version `text_editor_20250728`.